A user who deletes a chat in Claude Desktop on third-party (3P) 20.3155.0 or later keeps its live artifact (interactive page), design, or deck if another chat, a task, or a Code session also changed it. That isn't always permanent: where a second chat made changes, the app's idle cleanup may take the item when the last such chat goes. The cleanup applies the same last-chat timing when it deletes the original chat, waiting longer if the item is in use, and versions before 20.10192.0 disregard task and Code session changes there. These are the rules for artifacts that several chats changed.